`~/.claude/remote/` is where Claude Desktop, by default, installs software on a remote machine for SSH sessions. It puts two programs there for each user that it logs in as: Claude Code and a helper program, named `server` on Linux and macOS. Both run as that user, and neither installing nor starting them takes `sudo`. Administrators should review the rights that the login user holds on the remote machine, including that user's `sudo` rules.